**Adding a network share as a directory in Claude Code**

A Windows user who needs Claude Code to work in a folder on a network share should refer to it through a mapped drive letter. Since the September 1, 2026 release, version 2.1.257, a UNC share or a `/net/<host>` automount has been turned away with a message, without the path being touched first. That change covered the `--add-dir` flag, the `/add-dir` command and the `additionalDirectories` setting.